`Y21lay12YWxpZGF0aW9u` is the value that appears in `requestParameters.encryptionContext.associatedData` on the expected access-denied errors that AWS CloudTrail records when Anthropic checks a customer-managed encryption key (CMEK) on Claude Platform or Claude Enterprise. It isn't sufficient evidence of origin, since any caller can set it. A filter for these errors must also require `915198916910` in `userIdentity.accountId` and your key's ARN in `resources.ARN`.